# Claude Opus 5.6 as an exception to the storage model

The general model for Claude safety data has three arrangements, and each answers the question of where Sealed Safety Data, the encrypted record of prompts, responses and model reasoning, is kept. Anthropic managed is the default and uses Anthropic-managed storage. Enterprise Frontier Safeguards (EFS), a Zero Data Retention (ZDR) option in beta, uses a bucket in the customer's cloud account. Legacy ZDR retains none.

Claude Opus 5.6 adds conditions to this picture. Its baseline is a 30-day data retention requirement, which is lifted only when the organization qualifies to use the model with ZDR. EFS is one way to get there for an organization that is eligible for it. Legacy ZDR might be another: a holder of that arrangement should find out whether it can use Claude Opus 5.6 under Legacy ZDR, in which case EFS might be unnecessary for this model.

The link between EFS and the bucket loosens on two platforms. On Amazon Bedrock, Claude Opus 5.6 data might not be written to the customer's bucket by EFS, and an eligible customer can qualify for ZDR on the model without owning one. Claude Models on Google Cloud (Google managed) follows the same pattern, as EFS might not write this model's data to the bucket and eligible customers can qualify for ZDR without a bucket.

Google Cloud carries one further instruction. A customer there asks its Anthropic account team to confirm ZDR for Claude Opus 5.6 before relying on it, and this applies even when a bucket already exists.